A growth analyst at a software startup is writing a ticket for the engineering team. The planned Zoom webinar tool will read a webinar's tracking data, fetch the webinar's token and generate invitation links, and the ticket has to name the permissions.

The granular-scopes reference in the Zoom plugin of Anthropic's knowledge-work-plugins repository supplies them. It pairs Zoom API endpoints with granular OAuth scopes, the permission strings listed for each call. According to the reference:

- Get webinar tracking sources uses `webinar:read:list_tracking_sources`.
- Get webinar's token uses `webinar:read:token`.
- Create webinar's invite links uses `webinar:write:invite_links`.

Each also has `:admin` and `:master` variants, for example `webinar:read:token:admin` and `webinar:write:invite_links:master`. Two of the three are read scopes, and creating invite links is a write scope, so the ticket lists the three strings separately.